Clicking "Arrange tables" in a wedding seating planner runs a Go handler that defines a brand-new Claude assistant, with the same instructions as last time, before doing any work. After a busy weekend the developer has hundreds of identical definitions.

They pile up because agents in Claude Managed Agents are persistent. An agent is the object that carries the model, system prompt and tools, and it should be created once, during setup:

```go
agent, err := client.Beta.Agents.New(ctx, anthropic.BetaAgentNewParams{
    Name:   "Seating Planner",
    Model:  anthropic.BetaManagedAgentsModelConfigParams{ID: "claude-opus-5-6"},
    System: anthropic.String("You arrange wedding seating charts."),
})
if err != nil {
    panic(err)
}
fmt.Println(agent.ID) // store this value
```

The handler then reads the stored ID and passes it to every `client.Beta.Sessions.New` call. Agent creation must stay out of the request path; in production it belongs in setup.